# Same, cheaper, or worth checking: sorting the move from Claude Fable 5.1

It helps to sort the baseline settings of Claude Fable 5.2 and Claude Mythos 5.2 into three groups before reviewing Messages API code written for Claude Fable 5.1.

**Same as Claude Fable 5.1.** Code that already respects these rules needs no change for them:

- Adaptive thinking, where the model decides when and how much to think, is always on.
- Effort defaults to `high`.
- The assistant message can't be prefilled, and a tool call can't be forced.
- `temperature`, `top_p`, and `top_k` are left out.
- Structured outputs are unavailable in organizations with customer-managed encryption keys (CMEK).
- Data retention of 30 days is required.

**Cheaper.** A million input tokens costs $8 USD instead of $10, a million output tokens $40 USD instead of $50, and a million prompt cache read tokens $0.20 USD instead of $0.25. The older figures apply to Claude Fable 5.1 and Claude Mythos 5.1, and the cache read prices hold only for the models named here.

**Worth checking.** A rollback is the first item. Switching a conversation back to Claude Fable 5.1 drops its reasoning without an error, and some other model switches do the same, so confirm which switches keep reasoning before moving a conversation in either direction. Accounts are the second item: thinking blocks from a 5.2 model are dropped when sent by an account that neither produced them nor is linked to the producer, and the request still succeeds. Service options are the third. Priority Tier supports neither 5.2 model, while fast mode works for both in Messages API requests, with platform availability listed per model.